Dana runs Claude Code in her terminal with a handful of command-line options she depends on. Now she is writing a GitHub workflow that runs Claude on pull request comments, and she is hunting for a separate workflow setting for each of those options.

She doesn't need one per option. Claude Code GitHub Actions, the GitHub Action that runs Claude Code inside a repository's workflows, has an optional input called `claude_args`. It sits under `with:` in the `anthropics/claude-code-action` step, and it accepts any Claude Code CLI argument. Dana writes her flags into it as one string:

```yaml
- uses: anthropics/claude-code-action@v1
  with:
    claude_args: "--max-turns 5"
```

The contents of that string are passed to Claude Code as CLI arguments when the step runs.